**Q: No permission policy in managed settings here. Can the plain prompt still hold over a user plugin's allow?**

It can. In Claude Code the plain prompt is an ask that names nothing and that no host answers. Besides the case where managed settings set permission policy, the sec-default mod holds it over a person's plugin's allow in five situations: in a cloud session, in a session its starter holds to auto, where the host restricts personal config, where `--settings` set `permissions.disableBypassPermissionsMode`, and where a read fails. Outside those situations, and with no managed permission policy, the plugin's allow settles the prompt and no notice is shown.